The 404 counter on a dashboard climbs by one every time a certain customer writes to a TypeScript furniture-assembly helper running `claude-sonnet-5`. The answers arrive, yet each is preceded by a failed request and then a complete re-upload of the chat.

This app relies on the SDK thread helper for message threads (beta). When a continue request, which sends only new messages, returns `thread_not_found`, the helper replays the full conversation in a new create request. If the first continue request after that replay returns `thread_not_found` again, the API might be unable to store that conversation. With default settings, the helper goes on replaying every turn.

Creating the helper with `unsupportedRequestBehavior` set to `continue_unthreaded` ends the pattern, because the helper then stops using `thread` on that second miss. The same setting also makes it carry on without `thread` after a `thread_unsupported_request` error.